The courier integration behind a florist's ordering assistant labels deliveries "in_transit", "delivered" or "error". To save a step, the developer copies that label straight into each tool answer's progress field, and the Claude Messages API refuses the request.

The 400 `invalid_request_error` reads `Input should be 'running', 'completed' or 'failed'`. With async tools, the `status` field of a `tool_result` block accepts only those three strings, and the error means that the block holds another value.

Translate the courier's labels: "in_transit" to `"running"`, "delivered" to `"completed"`, "error" to `"failed"`. The original label can go in `content`:

```json
{"type": "tool_result", "tool_use_id": "<id of the call>", "status": "running", "content": [{"type": "text", "text": "Courier state: in_transit"}]}
```

A request with a running result also needs the wait tool in `tools`, and a `"failed"` result needs non-empty text.